**Minute-by-minute usage for a three-day event**

An esports organizer on Claude Enterprise wants a per-minute token chart of a Friday-to-Sunday tournament. The old script asked `usage_report` for the whole weekend at once and never set an end time. That worked because the legacy `usage_report` and `cost_report` endpoints treat `ending_at` as optional and let `1m` buckets span up to 31 days.

The beta Usage and Cost Analytics API has different rules. The parameter `bucket_width` becomes `time_bucket_width`, with the same values. It is optional, and the legacy `1d` default is gone. When it is set, `ending_at` is required, and `1m` buckets cover at most 24 hours per request. The tournament therefore takes three requests. This is the first, in Python:

```python
client = anthropic.Anthropic()

rows = client.beta.organization.analytics.usage.list(
    starting_at="2026-09-04T00:00:00Z",
    ending_at="2026-09-05T00:00:00Z",
    time_bucket_width="1m",
    limit=1000,
)
```